**Q: I want an eval case proving my Claude Code skill stays quiet on unrelated requests. How do I make that check count toward the score?**

Set `arm: both` on the grader. In a two-arm `claude plugin eval` run, each case runs with the plugin loaded (the with-arm) and without it (the without-arm), and every `tool_used` grader whose `tool` is `Skill` is normally excluded from the score. `arm: both` scores the grader in both arms. That is the right setting for a "must not invoke the skill" check, which uses `min: 0` and `max: 0`:

```markdown
---
type: tool_used
tool: Skill
input_match: '"skill"\s*:\s*"(?:[\w-]+:)?your-skill-name"'
min: 0
max: 0
arm: both
---
```

Replace `your-skill-name` with the skill's directory name under `skills/`.